A director of analytics at a regional retail chain was planning her trip to Google Cloud Next. Her team's reports took too long to turn into decisions, and she wanted to talk face to face with people who knew how an AI model might help with that work, not just watch a stage demo.

Anthropic had an invitation that fit. On a page titled "Google Cloud Next: Elevate Your Cloud With Claude," the company invited people to meet with its AI experts at dedicated meeting spaces during the event. Anthropic said it would use those meetings to showcase how Claude, its AI model, can enhance business intelligence and accelerate end-to-end customer experiences. Her question about reporting fell under the first of those topics. Her route was to take up that invitation and book time with Anthropic's experts in one of its meeting spaces at Google Cloud Next.